A brewery's tasting-notes generator, written in Ruby, already uses one experimental Claude capability. Now it needs a second in the same call, and the developer's first idea is to glue the two names into one string.

With the Claude SDK, betas (experimental features that aren't yet in the standard API) are listed one by one, and the SDK sends the `anthropic-beta` header. In Ruby the call goes through `client.beta` with `betas: ["feature1", "feature2"]`. Four other SDKs use the same list idea:

- TypeScript, identical to Ruby: `betas: ["feature1", "feature2"]`
- Python: `betas=["feature1", "feature2"]`
- PHP: `betas: ['feature1', 'feature2']`
- C#, with a capital letter: `Betas = ["feature1", "feature2"]`

The beta namespace is `$client->beta` in PHP and `client.Beta` in C#. `feature1` and `feature2` stand for the exact names given in each feature's documentation.